More capacity to build and scale with Claude was the stated purpose of two Claude API changes in July 2025. Accounts with usage tier 1–4 rate limits received them at once and did not have to do anything. The changes were rate limit increases for Claude Sonnet 4 (July 17, 2025) and Claude Opus 4 (July 24, 2025). A further Claude API rate limit increase on August 26, 2025, targeted Claude Sonnet 4's 1M token context window.